**Q: Python newbie here. I read that prompt caching can cover what a tool returns. Where exactly does the `cache_control` thing go when the SDK is running the loop for me?**

It goes on each `tool_result` block, which you reach inside the loop of the Claude Python SDK's tool runner (beta). Fetch the turn's results, tag the blocks, then append the assistant message together with the edited response:

```python
runner = client.beta.messages.tool_runner(
    model="claude-opus-5-6",
    max_tokens=1024,
    tools=[search_documents],
    messages=[{"role": "user", "content": "Find our notes on Boston's climate"}],
)

for message in runner:
    tool_response = None
    if message.stop_reason == "tool_use":
        tool_response = runner.generate_tool_call_response()

    if tool_response is not None:
        for block in tool_response["content"]:
            if block["type"] == "tool_result":
                block["cache_control"] = {"type": "ephemeral"}
        runner.append_messages(message, tool_response)
```

The final `append_messages` call takes both arguments, and it keeps the runner from adding the untagged original result.